**I'm new to this and would like to make my own Claude plugin. Do I have to write all the files by hand?**

Not unless you want to. Go to the plugins page at claude.ai/customize/plugins and select **Add**, which offers two ways to make a plugin, a package of skills, MCP connectors, commands, and agents:

* **Create with Claude** starts a conversation in which Claude builds the plugin with you.
* **Create a plugin** opens an editor where you write the plugin's files directly.

The first option suits you if you'd rather not write the files yourself. A plugin can also be built as a folder for other people to install.